**How does right-clicking work in the `computer` toolset of the Claude Messages API, and where does the click land?**

The tool for it is `right_click`, whose input type is `ComputerRightClickInput`. It clicks the right mouse button, and the location depends on whether `coordinate` is present. When an (x, y) pixel coordinate is specified, the click happens there. When `coordinate` is omitted, the click happens at the current cursor position. A call to this tool takes the form of a `ComputerRightClickToolUseBlock`, an object with `type: "tool_use"`, `name: "right_click"` and `toolset_name: "computer"`, and the `ComputerRightClickInput` goes in its `input` field.